A freelance web developer named Tomás builds a booking site for a climbing gym with Phoenix. His repository mixes application modules, small scripts and page templates, and he wants to know whether a language add-on for Claude Code will cover all of them or only the main code.

The Elixir LS plugin for Claude Code supports three file types, and together they match what he has:

- `.ex` files, which hold Elixir source
- `.exs` files, which are Elixir scripts
- `.heex` files, which are Phoenix HEEx templates

The plugin connects Claude Code to the ElixirLS language server, which supplies code intelligence and diagnostics. Since `.heex` is on the supported list alongside `.ex` and `.exs`, Tomás's templates fall within the plugin's scope just as his modules and scripts do.